A user who asks for captions in a custom typeface gets a similar Google Font instead, under the guidance that the QuickDesign skill (anthropics/claude-plugins-community repository) gives Claude. The limit comes from fal, which hosts the `fal-ai/workflow-utilities/auto-subtitle` endpoint and, the skill says, fetches fonts from fonts.google.com and nowhere else. For that reason Claude is told not to pass a non-Google-Font name when captioning a video with `quickdesign video subtitle`. The option that this rule governs is `--font`:

```
--font <name>              Any Google Font name (Montserrat, Inter, Poppins, Bebas Neue, etc.)
```